**Should I turn prompt caching off once our cost push is over?**

*We enabled it on our Claude API calls to get through an expensive month. I figured it was a temporary measure.*

Leave it on. Prompt caching is a free win on the Claude API, which means it lowers what you pay without lowering output quality, and it is meant to stay on permanently. There is no quality to win back by disabling it. That sets it apart from tradeoff levers such as effort or model choice, which save money by changing what the model can do. As a free win, caching also goes in early, ahead of any of those tradeoffs.